The `context` string in the Claude Cookbook evaluator-optimizer loop (Python, December 2024) is what the generator receives on a retry, after the evaluator has returned something other than PASS. It opens with the line `Previous attempts:`, lists every result stored in the `memory` list with a `- ` prefix, and ends with the latest evaluator feedback. The loop then passes it to `generate` as the third argument.

```python
context = "\n".join(
    ["Previous attempts:", *[f"- {m}" for m in memory], f"\nFeedback: {feedback}"]
)
thoughts, result = generate(generator_prompt, task, context)
```